**Q: I administer Claude for my company. Once people start installing artifacts as desktop apps, do those apps get full access to their computers straight away?**

Not on Team or Enterprise plans. On both, full access to the computer for artifacts installed as apps is off until an admin turns it on. Anthropic states this separately from whether installing is allowed at all. A Team organization can have installing on by default while full computer access remains off, and on Enterprise, where an Owner has to turn installing on, full access also stays off until an admin enables it. These terms come from the November 24, 2026 beta announcement for Claude Desktop on Mac and Windows.